Reviewing a teammate's draft at a chess-tournament platform, a developer notices two things: the Google key is given as a file path, and the two permissions Claude needs are written as an array.

Both need changing for a `gcp_service_account_key` credential in the Claude Tag API, a beta for Claude Enterprise organizations only. The required, secret `key` is a string containing the text of the Google Cloud service account's JSON key file. The required `scope` holds one or more OAuth scopes separated by spaces. In Python, the `auth` value for the Bundle credential becomes:

```python
from pathlib import Path

auth = {
    "type": "gcp_service_account_key",
    "key": Path("service-account-key.json").read_text(),
    "scope": "FIRST_SCOPE SECOND_SCOPE",
}
```

The two placeholders stand for real scopes such as `https://www.googleapis.com/auth/devstorage.read_only`. Responses return `scope` but leave out `key`.